Checking an email address in real time, from inside the assistant a person is already using, is the job described by one plugin listing in the Claude marketplace. By that listing's account, the verification looks at deliverability, covers disposable addresses and role addresses, and includes typo fixes. The plugin in question is MailProbe, whose summary opens with "Verify email addresses in real time from your assistant".